A bakery owner's nephew, Kwame, built her a kitchen assistant on the Claude API. At dawn she types, "The dough went in just now, so when is two hours up?" The assistant can't give her a clock time that she trusts, and she has started typing the time into every message herself.

Claude Academy's "Building with the Claude API" course calls this limited time awareness: Claude might know the current date, but not the exact time. The fix the course uses in its reminder project is a custom tool, something the developer builds to fill a gap in what Claude can do naturally. Kwame should build a "get the current date time" tool that returns the current date and time precisely, and give it to Claude. Claude can then get "just now" from the tool, and the baker can stop reading the wall clock into the chat.